The Rate Limits API is a set of endpoints within the Claude Admin API. It returns the rate limits configured for an organization and for each of its workspaces, so a program can read the same information that a person sees on the Rate limits page in the Claude Console. The API also has a write side: it can set a workspace's rate limits and clear them again.